An IT administrator notices that several developers are paying for an AI assistant with their own cards, and she wonders whether to treat that as a sign of something. Deepgram, the speech-model startup, saw this pattern before it formalized access to Claude. Adoption was outrunning any official plan: engineers moved from personal API keys to Claude Max subscriptions paid out of pocket. Kris Efland, Deepgram's VP of Engineering, counted that as a loss for the company. "If your best people are paying out of pocket to get around your limits, you've already lost more than the license would've cost," he said in Anthropic's case study. Deepgram later formalized engineer access by moving to Claude Enterprise.